Lucía, a backend developer, followed her company's setup guide and set several environment variables so that Claude Code would go through the internal network path. Claude answers her questions, yet she can't tell whether her requests take that path or bypass it.

The `/status` command in Claude Code settles it. Typed inside a session, it reports which provider, base URL, and proxy that session is using:

```
/status
```

Lucía compares the result with what she intended. The proxy should match the corporate proxy, the HTTP/HTTPS server she configured with `HTTPS_PROXY` or `HTTP_PROXY`. The base URL should match her company's LLM gateway, the service that handles authentication and routing between Claude Code and the cloud provider, configured with a variable such as `ANTHROPIC_BASE_URL`. The provider should be the one her team deployed through.